**The `oid` claim as the caller's identity with Entra ID**

`oid` is the claim that a self-hosted Claude Managed Agents server should use to identify people when Microsoft Entra ID is the identity provider. Select it in the issuer entry under `auth.issuers`:

```yaml
subject_claim: oid
```

The default doesn't suit Entra ID, which gives a person a different `sub` in each client application. Without this line, the server would record one person as several creators.